The reliable knowledge cutoff of a Claude model is the date through which its knowledge is most extensive and reliable. For Claude Mythos 5, that date is January 2026. Anthropic lists the training data cutoff as a separate specification, and on Claude Mythos 5 it falls in the same month, January 2026.